**Finding the PHP SDK release behind a new error code**

Message creation gained a new error code on 2026-12-21 in version 1.24.0 of the Anthropic PHP SDK: `cmek_not_approved`. Three days before, version 1.23.0 (2026-12-18) brought two organization-named codes, `organization_mcp_servers_disabled` and `organization_media_urls_disabled`, plus `schema_compilation_rate_limit_exceeded`. The earliest of this group dates from 2026-12-14, when version 1.21.0 introduced `mcp_server_name_invalid`.